**The role of `MessageAccumulator` in a streamed structured request**

`MessageAccumulator` is the Claude Java SDK's collector for streamed responses. Structured outputs, the feature that makes Claude's reply follow a JSON schema, can be combined with streaming, and the JSON then arrives as strings spread over many stream events. The accumulator gathers those strings. This step has to finish before deserialization begins, because the JSON can be turned into a Java object only after the full response has come in.